**I'm setting up an autonomous agent to scan the MCP spec for problems and file issues on its own. Any restrictions I should know about first?**

Yes. AI agents contributing to the Model Context Protocol (MCP) project must follow `AGENTS.md`, a file in the `modelcontextprotocol/modelcontextprotocol` repository on GitHub. It limits when agents can open issues and pull requests, so your agent isn't free to file whatever it finds. Read the rules at https://github.com/modelcontextprotocol/modelcontextprotocol/blob/main/AGENTS.md and build your agent's behavior around them before you turn it on.

Other MCP rules still hold alongside that file. Contributors have to disclose any AI assistance, the Code of Conduct applies in every repository, and only members of the `modelcontextprotocol` GitHub organization can open pull requests on the specification repository.